Manual list upload is Path B of the `--contracts` mode in integration-management, a post-closing M&A skill from Anthropic's claude-for-legal corporate-legal plugin. It accepts the Material Contracts schedule from the purchase agreement's disclosure schedules, a CSV or Excel export from a contract management system, or a manually prepared list. Contract Name and Counterparty are the minimum required columns, while Contract Type, Annual Value and Assignment Clause text are helpful but optional. Any contract listed without assignment clause text has its `assignment_mechanism` set to "not_reviewed" and is flagged for follow-up.